**Claude Security and Continuous Scanning**

Claude Security is an Anthropic product that scans code repositories and reports findings, meaning the issues a scan turns up for a team to review. On October 21, 2026, Anthropic announced in its Claude changelog a beta version under the headline "Claude Security keeps scanning as your code changes." The entry summarized three capabilities: the product follows repositories, tracks findings until they are fixed, and connects to a team's other tools by API and by MCP.

The central change concerns when scanning happens. Claude Security used to wait for a person to start a scan. In the October 2026 version it does not wait. It watches a team's repositories as the code in them changes, and once it has raised a finding it stays on that finding until the finding is fixed.

Deciding which findings deserve attention is partly shaped by the team itself. According to Anthropic, the context that a team adds to Claude Security helps it decide what matters.

The same release introduced role-based access controls, a way of assigning permissions according to a person's role. With them, admins determine three things: who may create projects, who may view projects, and who may triage findings. The scanning therefore runs without anyone triggering it, while the admin-set roles govern which people can set up, see, and act on the work.